`CMA_LIMITS__MCP_CALL_TIMEOUT` is the variable that matches the key `limits.mcp_call_timeout` on a self-hosted Claude Managed Agents server. The value is a duration, `4m` by default, and it applies to each MCP tool call individually. When one call runs that long, the server gives it up. Model calls aren't covered by this setting and have their own limit, `limits.model_call_timeout`.